**I've got a `PluginShare` object back from the Claude API and I'm trying to work out who actually granted it. Where should I be looking?**

Look at the Plugin that the share belongs to. A `PluginShare` represents one share given by the owner of a member-owned Plugin, and the member who gave it is the Plugin's `owner`. So once you know which Plugin you are dealing with, its `owner` answers the question. The same holds for the shares listed by `GET /v1/organizations/plugins/{plugin_id}/shares`: whether a share went to every member of the organization, to an RBAC Group, or to one member, the person who gave it is the `owner` of the Plugin named in the path.